A logistics dashboard gives Claude hundreds of shipping tools to look through. Its system prompt tells Claude to list every carrier name in each lookup, and the developer now sees some lookups fail once that list gets long.

The Claude API's tool search tool, which loads tool definitions on demand, caps the length of search input. Regex patterns can be at most 200 characters, and BM25 queries can be at most 500 characters. This dashboard uses the regex variant:

```json
{
  "type": "tool_search_tool_regex_20251119",
  "name": "tool_search_tool_regex"
}
```

A pattern over 200 characters produces a 200 response whose body holds a `tool_search_tool_result_error` with `error_code` set to `invalid_tool_input`. The developer can drop the instruction to enumerate carriers and give the tools a shared name prefix, such as `carrier_`, so that one short pattern matches the whole group.